To move tickets forward from within Claude, a technician can have the queue read, updates drafted and new tickets opened with service and priority correctly set from the start. That is the claim of the Claude marketplace listing whose tools include `get_helpdesk_services`, `get_helpdesk_ticket`, `get_helpdesk_ticket_history`, `add_helpdesk_ticket_comment` and `create_helpdesk_ticket`. These helpdesk tools belong to the LogMeIn Resolve connector.